`claude_chat_deleted`, `claude_project_deleted` and `claude_published_artifact_deleted` are deletion activity types in the Claude Compliance API Activity Feed. None of them is recorded when the organization's retention policy deletes the chat, project or published artifact. A missing `*_deleted` activity therefore does not mean the content still exists. An admin's change to the retention policy itself is recorded, as a `data_retention_periods` update in `claude_organization_settings_updated`.